**Q: I assumed I could hand a Claude Managed Agents session a path on my laptop and it would read the file. How do local files actually get in?**

Local files reach the session by ID, in two steps. First upload each file through the Files API, which returns a file object with an ID. Then mount that ID when you create the session (the run that binds an agent to an environment). In the Python SDK, the upload is a beta call that takes a tuple of file name, bytes and content type:

```python
from pathlib import Path
from anthropic import Anthropic

client = Anthropic()
path = Path("calc.py")
calc_file = client.beta.files.upload(
    file=("calc.py", path.read_bytes(), "text/x-python")
)
```

The mount is an entry in the `resources` list of `client.beta.sessions.create`, such as `{"type": "file", "file_id": calc_file.id, "mount_path": "calc.py"}`.